**We run ads in a lot of places, including Walmart and ChatGPT. Which data sources can Adspirer Marketing Analytics & Attribution actually pull from?**

Both of those are covered. On the advertising side, the Adspirer Marketing Analytics & Attribution plugin in the Claude marketplace reads Google Ads, Microsoft Advertising (Bing Ads), Meta Ads (which covers Facebook and Instagram), TikTok Ads, LinkedIn Ads, Amazon Ads, ChatGPT Ads and Walmart Connect. That makes eight ad platforms. Alongside them it reads three Google products for measurement: Google Analytics (GA4), Google Search Console and Google Tag Manager. Access to all of these is read-only, so the plugin can report on and analyze the data but cannot alter the accounts it comes from.